To see the Arfiti server's accounts receivable aging in Claude, with certification, figures overdue by 1+ days, credits, optional days sales outstanding over the real period and labelled example follow-up, a user of the Arfiti plugin runs /aged-receivables. The accounts payable counterpart shows certification, overdue (1+ days) vendors, amounts coming due, credits and optional days payables outstanding over the real period, and its command is /aged-payables. The two commands share one formatter, format_aging.py.